**Q: What happens in a Zoom Video SDK web app if someone clicks "block" on the camera prompt, and how should I handle it?**

When the browser denies camera or microphone permission, `startVideo()` or `startAudio()` fails. The partner-built Zoom plugin's web troubleshooting guide (anthropics/knowledge-work-plugins) handles the camera case by wrapping `await stream.startVideo()` in try/catch and inspecting `error.type`. If the type is `'INSUFFICIENT_PRIVILEGES'`, the code treats it as denied permission and tells the user to allow camera access in browser settings:

```javascript
try {
  await stream.startVideo();
} catch (error) {
  if (error.type === 'INSUFFICIENT_PRIVILEGES') {
    // Permission denied - guide user
    alert('Please allow camera access in browser settings');
  }
}
```

Confirming camera and microphone access is also an item on the guide's quick diagnostic checklist.